**Q: Our board wants outside help rolling out Claude. Has Anthropic named any firms that support nonprofits with adoption?**

Yes. In its October 26, 2026 announcement of the Claude for Nonprofits plugin, Anthropic listed twelve partners that can support nonprofit adoption of Claude: Accenture, Boston Consulting Group (BCG), The Bridgespan Group, Civis Analytics, Deloitte, fusionSpan, Idealist Consulting, Myridius, SapienAI, Slalom, v4c.ai, and Vera Solutions. Anthropic called this a growing group. It offered these partners as one answer to a barrier nonprofits had raised, which was having too few people with the skills to put AI to work.